Two subsidiaries of a media group share one Slack Enterprise Grid, and each paired its workspace with its own Claude organization. An editor mentions @Claude in their joint newsroom channel and reads: "This channel is shared among several Claude workspaces, so Claude cannot respond here." His administrator spends an hour changing guest options with no effect.

No setting will change this outcome. Claude Tag, which brings Claude into Slack, posts this refusal when a channel is shared across more than one workspace in an Enterprise Grid and those workspaces are paired to different Claude organizations. No single organization's settings cover the channel, so Claude declines regardless of the guest policy or any scope setting. The editor can move the conversation to a channel that belongs to one workspace, or to a DM.